**`user_profile_not_billable` after disabling operator-only authentication**

`user_profile_not_billable` (`403`) is the expected Claude API response when you have turned off operator-only authentication and your service account alone tries to bill a customer. In that mode of Claude Platform linked billing (beta), nothing but the customer's own access token can charge them, even while they show as **Linked**.

- If you hold their access token, send the request with it, refreshing the OAuth tokens beforehand if it has expired.
- If you have no refresh token, or the refresh answers `invalid_grant`, link the customer again.